`litera__upload_document`, `compare__compare_documents`, and `compare__perform_redline_summarization` are three of the tools in the Litera connector for Claude. The first is the only listed tool with the `litera__` prefix. The other two carry the `compare__` prefix and are the connector's comparison tools. Comparisons through the connector require a Practice of Law Pro or Advanced license.

```
litera__upload_document
compare__compare_documents
compare__perform_redline_summarization
```